The "as-tool" example run in Anthropic's GitHub repository anthropics/single-agent-loop-kit is a recorded run of the support-desk example, made on 2026-10-09 with the model `claude-opus-5`. It made one change, item 4 of its plan's worklist: calling the `diagnostics` subagent as a tool with a structured result. The plan records the change as variant `v1`, on branch `as-tool-diagnostics` at commit 52251d4, compared with the variant `baseline`. Worklist items 1 to 3 were not started in that session.